**`allowedPluginMarketplaces` in Claude Desktop on 3P**

`allowedPluginMarketplaces` is a managed-configuration key for Claude Desktop on 3P (third-party deployments), named "Plugin marketplaces" in the app and available since version 1.17377.1. Its value is an array of objects. Each object points to a Git repository or a hosted `marketplace.json` file, and Claude Desktop shows each one as a plugin marketplace on its Plugins page.

```json
{
  "allowedPluginMarketplaces": [
    { "source": "github", "repo": "example-org/plugins" }
  ]
}
```